**Does the Tomorrow.io app for Claude break pollen down by type? I get hay fever, and I believe it separates trees from grasses.**

It does. The Pollen Forecast widget in the Tomorrow.io Weather MCP App shows pollen levels for three categories: tree, grass, and weed. The app's Claude marketplace listing says the widget is meant for allergy planning. If grass is what sets off your hay fever, you can read that level apart from the tree and weed levels. Like the app's other widgets, Pollen Forecast is described in the listing as using real-time data and working for any location you name.